For a Ruby inventory app at a bicycle shop, the launch script contains a step that deletes a blank key variable. A shared env file defines `ANTHROPIC_API_KEY` with no value, and that blank used to stop the real token from being found.

The Anthropic Ruby SDK release for API version `2026-10-21` handles this itself. An empty `ANTHROPIC_API_KEY` or `ANTHROPIC_AUTH_TOKEN` counts as unset. Earlier versions let an empty `ANTHROPIC_API_KEY` hide the token and everything after it.

When `Anthropic::Client.new` gets no credential argument, it uses the first Claude API credential it finds, in an order that has not changed:

1. `ANTHROPIC_API_KEY`
2. `ANTHROPIC_AUTH_TOKEN`
3. `ANTHROPIC_PROFILE`
4. the workload identity federation variables
5. the active profile on disk

With a blank key and a filled `ANTHROPIC_AUTH_TOKEN`, the shop's client now picks the token, and the cleanup step can go.